Months ago, an architecture firm's Owner switched off a Microsoft action for everyone. Now the partners want it back, though one cautious associate would rather keep Claude from using it freely on her own account.

Both wishes fit the Microsoft 365 connector's tool limits on Team and Enterprise plans. To turn on a tool that is **Blocked**, the Owner opens **Organization settings > Connectors**, selects **See details** from the **Microsoft 365** row's menu, and chooses **Always ask** or **Always allow** in the tool's row. To undo a choice instead, the Owner selects **X** (**Use connector default**) in that row.

The associate needs no special exception, because members can always choose something stricter for themselves than the organization's limit.